**Is checking stop_reason enough to spot a compaction?**

*My handler does `if response.stop_reason == "compaction"`. Anything wrong with that?*

Yes, it misses a case. With threshold compaction, the Claude API's beta feature (header `compact-2026-01-12`) that summarizes older context at a token trigger, a paused compaction does not always report that stop reason. When the summary was blocked, `stop_reason` comes back as `"refusal"`, and your condition never fires. Search the content for the `compaction` block, which is where the summary is returned. In Python:

```python
compaction_block = next(
    (block for block in response.content if block.type == "compaction"), None
)
```

A result other than `None` means the request reached compaction, whichever stop reason accompanied it. Check `compaction_block.content` next, because it is `None` when no summary was written.